Planning a week on Instagram raises several questions: how many posts a person can really make, what format and subject each should have, which call to action to use, and which Saypage page or automation stands behind it. Daily stories belong in the plan too. The Saypage plugin's Claude marketplace listing assigns these decisions to its content-calendar skill.